Fixing a typo seems harmless. A hotel booking agent on Claude Fable 5.2 has a tool described as "Chek room availability", and a developer corrects the spelling while guests have conversations open. Those conversations start returning 400s.

The Claude API's preserved-thinking prefix check confirms that everything before a replayed `thinking` block is unchanged, and it compares tools as full definitions: name, description and `input_schema`. Changing one tool's description, even by a letter, invalidates every thinking block produced before the change. Claude Fable 5.2 enforces the check on every account, so the result is a 400 unless the request sets `prefix_mismatch_behavior` to `"drop_block"`, in which case the blocks are dropped with `prefix_binding_mismatch`.

The remedy is to keep each tool's text frozen for the life of a conversation, so the corrected spelling reaches only new bookings chats.